**What programmatic tool calling saves (Claude API)**

Programmatic tool calling is the Claude API lever for chains of tool calls in which the intermediate results do not matter. The calls are run from code, and only the filtered result enters the model's context. According to its documentation, it used 24% fewer input tokens on agentic search benchmarks while also scoring higher. That figure is directional for other workloads, so a project should confirm the saving against its own eval.